**Recovering from a bad edit on a Docker host**

A wholesale bakery's developer recreates the containers that connect Claude to the delivery-route tool, and the log printed at the end holds an error instead of a startup message. Her instinct is to fix the typo while everything keeps running.

In a Claude Enterprise MCP tunnel on Docker Compose, the line to look for in the proxy's log is `mcp-proxy listening`. When it is missing, she first takes the host out of service so that it accepts no requests:

```bash
docker compose stop tunnel-client
```

Next she corrects the error and repeats the full command, not just part of it:

```bash
docker compose stop tunnel-client &&
  docker compose up -d --force-recreate mcp-proxy tunnel-client &&
  sleep 5 && docker compose logs mcp-proxy
```

Both run in the install's deployment directory. Once the line appears, the tunnel client's log is the next check.